**The log line to wait for when starting self-hosted Claude Managed Agents**

A line with `msg="cma-server listening"` is the signal to stop watching the log of a self-hosted Claude Managed Agents server during startup. It follows the build and launch of the containers, done from the release's `compose` directory:

```bash
docker compose up --build -d
```

To see the line arrive, follow the server's output, and leave with Ctrl+C afterward. The command for that is:

```bash
docker compose logs -f cma-server
```